**Anatomy of the escalation brief template**

The customer-escalation skill in Anthropic's customer-support plugin supplies a fixed template for the escalation brief, the document that hands a support issue to another team. Its header holds a one-line summary, a severity, the target team, the reporter and the date:

```
## ESCALATION: [One-line summary]

**Severity:** [Critical / High / Medium]
**Target team:** [Engineering / Product / Security / Leadership]
**Reported by:** [Your name/team]
**Date:** [Today's date]
```

Seven sections follow the header.

**Impact** lists the customers affected, the workflow impact (what they cannot do), revenue at risk if applicable, and time in queue.

**Issue Description** states the problem in 3-5 sentences.

**What's Been Tried** is a numbered list of troubleshooting steps and their results.

**Reproduction Steps** applies to bugs. Numbered steps come first, followed by the expected result, the actual result and the environment:

```
1. [Step]
2. [Step]
3. [Step]
Expected: [X]
Actual: [Y]
Environment: [Details]
```

**Customer Communication** records three items: the last update given to the customer, what the customer expects and by when, and the risk that the customer will escalate further.

**What's Needed** calls for a specific ask rather than a general request. The template's examples are "investigate root cause", "prioritize fix", "make product decision on X" and "approve exception for Y". The section also carries a deadline for resolution or an update.

**Supporting Context** closes the brief with related tickets or links, internal discussion threads, and documentation or logs.